**Design note: what a Claude Code self-hosted runner holds and can touch**

In a self-hosted environment (public beta for Team and Enterprise plans), a runner process on your host executes Claude Code cloud sessions. Three things need deliberate handling: the secret, the files under the base directory, and whose sessions the runner accepts.

The environment secret, labeled "environment key" in the claude.ai admin UI, is available through **Copy environment key** on the second step of the creation wizard. There is no second viewing: claude.ai shows it once, so losing it means replacing it. It also has a fixed lifetime, expiring 365 days after it was created. On the host, two commands store it, using `/etc/claude`, which requires root:

```bash
mkdir -p /etc/claude
(umask 077 && cat > /etc/claude/environment-secret)
```

The second command waits for you to paste the value, press Enter and press Ctrl-D. Typing into `cat` instead of putting the secret on a command line keeps it out of shell history, and `umask 077` in the subshell restricts reading to the file's owner.

The base directory, set by `--base-dir` on `claude self-hosted-runner`, is an absolute path that the runner can write to or create. The runner creates it when it starts, checks repositories out beneath it, and adds per-session directories there. It assumes ownership of whatever sits at `<base-dir>/<repo-owner>/<repo>` and can reset that checkout and overwrite or delete its files. Your home directory or a folder of your own clones is therefore the wrong choice; dedicate a directory to the runner.

Session ownership depends on `--lock-to-account`. Leave it off, and sessions that other people start can be picked up and run with your access to the machine. Harden the deployment before serving such sessions.